**What puts an agent loop in the top quarter for caching**

Reading 91.7% of input tokens from the cache marked the upper quartile of tool-using agents on the first-party Claude API, and 84.2% marked the middle. Anthropic drew these from 106,487 organizations and 303,003 organization-days over two weeks ending August 23, 2026. Days qualified only with caching in use and 10 or more requests that included tool definitions and tool results, with prompts holding at least 9 earlier tool calls on average. The metric is cache-read share, a yardstick for prompt cache health.